**Union or intersection? Asking about combined domain lists in Managed Agents multiagent sessions.**

It depends on the list type. In Claude Managed Agents (beta), `allowed_domains` lists intersect: `web_search` or `web_fetch` can reach a host only when every applicable allowlist covers that host. `blocked_domains` lists are a union, since they add together.

As an allowlist example, let the session's agent allow `example.com` and `example.org`, and let a listed subagent allow only `docs.example.com`. A listed domain covers its subdomains, so both lists cover `docs.example.com`, and the subagent can reach it. It can't reach `example.org` or `api.example.com`.

As a blocklist example, if the session's agent blocks `example.net` and the subagent blocks `example.org`, the subagent's tool is shut out of both hosts.